**Which tools does the Ivo plugin expose to Claude? Exact names, please.**

The Ivo plugin for Claude provides four tools: `GetRoomRows`, `GetRooms`, `PollPromise` and `QueryRepository`. Those are the names as they appear in the plugin's Claude marketplace listing. The plugin as a whole connects Claude to Ivo for asking contract questions, comparing terms and retrieving extracted data with supporting quotes. Separately from the four tools, it includes a skill called `renewal-calendar` for building renewal calendars. Using the plugin requires a paid Ivo account with Intelligence access and permission to the relevant contract rooms.